Priya runs the web platform for a continuing-education company that streams lectures as Zoom webinars inside its own site. Instructors want to survey the audience mid-lecture, and Priya wants her page to show a voting area only when surveys can actually be used.

The Meeting SDK webinars reference in the partner-built Zoom plugin (the `zoom-plugin` directory of anthropics/knowledge-work-plugins) starts webinar polling in the Zoom Meeting Web SDK with a dedicated polling client. She obtains it from the main SDK client with `client.getPollingClient()`, then calls `isPollingEnabled()` on it to check whether polling is available.

```javascript
const client = ZoomMtgEmbedded.createClient();

// after client.init(...) and client.join(...)
const pollingClient = client.getPollingClient();
const isAvailable = pollingClient.isPollingEnabled();
```

The value in `isAvailable` tells her page whether polling is available, and the same `pollingClient` object is later used to submit attendees' answers.